After each deploy, a résumé-review service loses its typing effect for conversations already in progress. The backend asks for incremental text when it first connects to a new Claude Managed Agents session, but its restart code reconnects with no options, assuming the session remembers the choice.

Sessions store no such setting. The live-preview opt-in, the `event_deltas[]` query parameter, belongs to one stream connection. Deltas go only to the connection that asked for them, and only while it stays open. The rule is the same for the session-level stream and for each thread's stream at `GET /v1/sessions/{sid}/threads/{tid}/stream`.

Pass the option on every connect, restarts included. In the Python SDK:

```python
stream = client.beta.sessions.events.stream(
    session_id=session.id,
    event_deltas=["agent.message"],
)
```

A connection without it still receives complete, buffered `agent.message` events, each one after its model request finishes.